**Recording a project's essential commands for Claude**

To tell Claude how to install, run, build, test and lint a project, a CLAUDE.md file can pair each command with a short description in a two-column table. The angle-bracket placeholders in the rows below stand in for the project's own commands:

```markdown
| Command | Description |
|---|---|
| `<install command>` | Install dependencies |
| `<dev command>` | Start development server |
| `<build command>` | Production build |
| `<test command>` | Run tests |
| `<lint command>` | Lint/format code |
```

This table sits under a `## Commands` heading and is the Commands template that the claude-md-improver skill, in Anthropic's claude-md-management plugin, supplies in its `templates.md` reference.